**Control Chrome's ten tools, compared by area of work**

The Claude plugin marketplace lists Control Chrome as an extension that lets Claude control tabs, windows and navigation in Google Chrome. It enables tab management, navigation, page content reading and browser automation. Claude does this work through tools, the named operations that the extension makes available to it. Control Chrome supplies ten tools, and their names suggest the following grouping against the four areas.

| Area | Tools whose names fit it |
|---|---|
| Tab management | `get_current_tab`, `list_tabs`, `switch_to_tab`, `reload_tab`, `close_tab` |
| Navigation | `open_url`, `go_back`, `go_forward` |
| Page content reading | `get_page_content` |
| Browser automation | `execute_javascript` |

Half of the set concerns tabs: five of the ten names contain the word "tab" or "tabs". Three names describe movement, with `open_url` referring to a web address and the pair `go_back` and `go_forward` referring to opposite directions. One name, `get_page_content`, matches the ability to read what is on a page, and `execute_javascript` is the only name that mentions a programming language.

The grouping in the table is a reading aid based on the tool names, since the marketplace listing presents all ten in one flat list. All of the tools belong to an extension that works with Google Chrome, yet Google is not affiliated with Control Chrome and has not endorsed it.